**Readers in the claude-for-legal security model**

Readers form the first tier of the three-tier worker split used by every managed-agent cookbook in Anthropic's anthropics/claude-for-legal repository. The cookbooks regard legal documents and court filings as untrusted input, and readers are the workers that touch those documents. Their tools are `Read` and `Grep` only, with no MCP, no Write and no network. They return structured JSON with a cap on length. An instruction embedded in a document counts as data, not as a command.